Pull request labels such as `draft`, `in-review`, `accepted` and `final` mirror the status of a SEP, a Model Context Protocol (MCP) proposal. SEP-1850 (created 2025-11-20) makes applying them a duty of the sponsor, the Core Maintainer or Maintainer who champions the proposal. The labels and the markdown `Status` field should stay in sync, and the markdown file, versioned with the proposal, is the canonical record. SEP-1850 is Final and kept as a historical record of the accepted workflow.